Working alone as an independent biotech consultant, Samir prepares briefings on which proteins are linked to which diseases. He uses Claude for drafting, and he is tired of switching to a separate website each time he needs association evidence. There is no administrator to ask, so he has to set things up himself.

Samir needs the Open Targets connector, which gives Claude access to the Open Targets Platform for identifying and prioritizing therapeutic drug targets based on disease associations. An individual Claude user turns it on in three steps:

1. Navigate to Settings > Connectors.
2. Find "Open Targets".
3. Click "Connect".

Once it is connected, he can ask something like "What are the top five targets associated with Alzheimer disease?" and follow up on the evidence in the same conversation.